**Exposing your own code to a managed agent**

When an agent on Claude Managed Agents (beta) needs an operation that your application performs, you describe the operation and run it yourself. Because your code executes each call, checking the input and bounding what the operation can touch are your application's jobs. The description consists of a name, a sentence or two about what the tool does, and a schema for its input, added to the same `tools` array that holds the toolset. In Python:

```python
{
    "type": "custom",
    "name": "lookup_order",
    "description": "Look up one order by its ID.",
    "input_schema": {
        "type": "object",
        "properties": {"order_id": {"type": "string"}},
        "required": ["order_id"],
    },
}
```

An entry of this form is a custom tool.